**Q: I've always assumed the right way to prompt Claude is to ask it questions, since it's an assistant. Isn't that how it's meant to be used?**

For the first line of a prompt, Anthropic's "Building with the Claude API" course advises the opposite: use instructions, not questions. The course calls this being "direct," a principle about how you structure the request. It has two parts. Phrase the request as an instruction, and start it with a direct action verb such as "Write," "Create," or "Generate." A question like "What should this person eat?" therefore becomes a line that opens with a verb, such as "Generate a one-day meal plan for an athlete that meets their dietary restrictions."